**Keeping Claude from settling on the first explanation**

A 30% fall in a sales team's numbers last quarter could trace to the market, to individual performance, to organizational changes or to issues visible in customer feedback. A person who wants Claude to weigh all four angles, and not stop at whichever cause seems most obvious, can write them into the prompt as a sequence to work through. The Claude with Amazon Bedrock course on Claude Academy refers to such a sequence as process steps.